**Our gateway's logs show requests to a path ending in `-with-response-stream`, which I never configured. We run self-hosted Claude Managed Agents with `bedrock-invoke`. Where does that come from?**

The server adds it when streaming is on. For a gateway with `inference.gateway.format: bedrock-invoke`, the streamed call goes to the same address as `inference.gateway.url`, with `-with-response-stream` appended. A URL of `https://gw.example.com/model/{model}/invoke` therefore becomes `https://gw.example.com/model/{model}/invoke-with-response-stream`, and the model ID goes where `{model}` stands.

Since `inference.gateway.streaming` defaults to `false` for this format, someone must have enabled it, either in the settings file or through `CMA_INFERENCE__GATEWAY__STREAMING`. Keep it on if you want replies to arrive as the model produces them. Otherwise, set it back to `false`.